An access token from `gcloud auth application-default print-access-token` authenticates a request to check an MCP OAuth credential held in a Managed Agents vault. Four IDs fill in the URL: the Google Cloud project, the workspace, the vault and the credential. The POST is empty and carries `anthropic-version: 2026-10-21` with `anthropic-beta: managed-agents-2026-04-01`. This is how the beta `mcp_oauth_validate` call looks on Google Cloud (Anthropic managed):

```bash
curl https://claude.googleapis.com/v1/projects/$ANTHROPIC_GOOGLE_CLOUD_PROJECT/locations/global/workspaces/$ANTHROPIC_GOOGLE_CLOUD_WORKSPACE_ID/invoke/v1/vaults/$VAULT_ID/credentials/$CREDENTIAL_ID/mcp_oauth_validate \
    -X POST \
    -H 'Content-Length: 0' \
    -H 'anthropic-version: 2026-10-21' \
    -H 'anthropic-beta: managed-agents-2026-04-01' \
    -H "Authorization: Bearer $(gcloud auth application-default print-access-token)"
```